**The Cyber Verification Program and Claude Mythos on Bedrock**

The Cyber Verification Program is one of Anthropic's verification programs. An organization must be verified through a program like it to use the Claude Mythos models on Amazon Bedrock. Two such models are listed for the `bedrock-runtime` endpoint, Claude Mythos 5.2 and Claude Mythos 5.1, and both are marked as limited availability. Organizations that Anthropic has not verified cannot use either one.